**Matching an interaction to its MCP pattern**

When a server cannot finish a request until the client supplies more input, such as through elicitation, the exchange follows what the Model Context Protocol (MCP, 2026-07-28) calls Multi Round-Trip Requests, abbreviated MRTR. A client that wants server notifications delivered as they happen subscribes to a stream of them, and this is the Subscribe and Notify pattern. The simplest case, where one client request is answered by a result or an error from the server, is named Request and Response. Together these three are MCP's message patterns.